On his first morning at a game studio, Ilya gets a fresh laptop and a note saying the team reaches Claude through its Google Cloud account. He wants to install everything once rather than discover missing tools halfway through.

The team uses Claude Models on Google Cloud (Anthropic managed), where Anthropic operates the Claude API and Google Cloud handles access. Before starting, Ilya needs a Google Cloud project and the gcloud CLI installed. Two more items depend on his plans: Python 3.10 or later if he will call Claude from Python, and Claude Code version 2.1.307 or later if he will use Claude Code. He plans on both, so he checks his Claude Code version with the first command below, and he runs the second if the version is older than 2.1.307.

```bash
claude --version
claude update
```